**A project's tasks and status updates in Asana**

`GET /projects/{project_gid}/tasks` returns the tasks in an Asana project. It is offset-paginated, and its rows are the same ones that `GET /tasks?project=` returns. A neighboring endpoint, `GET /projects/{project_gid}/project_statuses`, returns the status updates posted on a project. Both descriptions come from the endpoint reference of the asana-api skill, in the asana plugin of anthropics/claude-tag-plugins.

```
GET /projects/{project_gid}/tasks
GET /projects/{project_gid}/project_statuses
```